A fundraising team's slide-deck agent refines a presentation over many turns, working in a container with skills loaded. When the developer slimmed the follow-up requests down to the newest instruction, the container setting went too, on the assumption that the server would remember it along with the chat.

A message thread (Messages API beta, header `message-threads-2026-08-12` on every request) stores the conversation but not the container `id`. The `container` field has to be present on each request of the thread that uses it, whether that request creates or continues the thread.

One part of that field is locked. The `skills` inside `container` count as a fixed field and must be the same every time, and a different list returns a 400 `thread_fingerprint_mismatch`. If the agent later needs another skill, the application starts a new thread by sending the full conversation in a request with `"thread": {"type": "create"}`.